RFC 6749 §5.1 is the standard that the token-exchange response follows in Workload Identity Federation for the Claude API. That exchange turns a JWT from your identity provider into an Anthropic access token. Normally the Anthropic SDK takes care of both the exchange and the refresh loop. The underlying HTTP request can also be made by hand, which is useful for debugging or for a programming language that has no SDK support.